**Q: A run finished as completed, yet one phase from its list never fired a start event, and my UI still shows it pending. Did I lose an event?**

**A:** Not necessarily. Phases in a Claude Managed Agents (beta) workflow run go one at a time, in the order of the `phases` list from `workflow_run.created`, and each at most once, but the API makes no guarantee of that pattern. A listed phase may never start, even in a run that completes. Your client should also cope with several phases open together and with a phase missing from `phases`. You can count on this much: any phase that starts also ends, and its end arrives before the run's `workflow_run.status_ended`.